Everyone in a book club's video sessions speaks English, and the volunteer who maintains the club's web app wonders whether captions require her to pick a second, target language as well.

They do not. Translation is optional in Zoom Video SDK for Web live transcription. The Zoom plugin's live transcription guide, kept in Anthropic's knowledge-work-plugins repository, says to use `setTranslationLanguage()` if needed, so an app calls it only when it wants transcriptions translated into another language. Her app can leave the call out.

Should Spanish-speaking readers join later, she can pass a value from the `LiveTranscriptionLanguage` enum, the SDK's set of named languages. Calling the same method with no argument disables translation.

```javascript
const transcriptionClient = client.getLiveTranscriptionClient();

await transcriptionClient.setTranslationLanguage(
  LiveTranscriptionLanguage.Spanish
);

// Disable translation
await transcriptionClient.setTranslationLanguage(); // No argument
```